**An append-only route for background and keep-tail compaction**

Compacting in the background, or keeping a verbatim tail of recent turns after a summary, has no natural append-only form without a beta. That is a problem under preserved thinking, the Claude API check on models including Claude Opus 5.5 and Claude Mythos 5.2 that requires replayed thinking to match its original history. On-demand compaction supplies the append-only form for both schemes. Support is limited to particular models and platforms, which a developer should confirm before adopting the beta, named `compact-2026-09-04`.